"That one costs twice as much per token, so cross it off," says the lead on a WordPress plugin-fixing service. Per-token price lists do not predict which Claude model is cheapest for a job.

The unit to compare is cost per completed task on the service's own traffic, and the candidates should include the larger model at reduced effort. Anthropic's runs on one coding subset illustrate the gap. A model with twice the token prices of the tier below it, run at `low` effort, matched that lower model at its default effort for about 7% more per solved task. Paying more is not always rewarded, though. Claude Fable 5.1 and the model one tier below it both largely saturate that subset, so the lower model at default effort matched Claude Fable 5.1 for a fraction of the cost.

The team should run real plugin tickets through each model-and-effort candidate before removing any.